**Making a Claude Tag channel inherit a setting again**

Sending null for a setting clears it from a Slack channel, which then inherits that Claude Tag setting; omitting a setting leaves it as it was. One refused value is enough to stop the whole request from storing anything. Group direct messages cannot take settings at all and produce a 400. These are the rules of the partial update that Anthropic's beta Organization API offers as Update Slack Channel:

```
POST /v1/organizations/claude_tag/slack_channels/{id}
```